The tres-cost-basis skill of the TRES Finance plugin for Claude Code sets a rule for applying historical prices that Claude has looked up for transactions with missing fiat values. When Claude calls the `bulkFiatEdit` mutation, it uses the looked-up unit price and sets both `startDate` and `endDate` to the day of the transaction. The tight range avoids overwriting prices on other transactions. For a $0.085 price on a transaction dated 2020-11-24, the relevant variables are:

```json
{
  "startDate": "2020-11-24",
  "endDate": "2020-11-24",
  "unitPrice": 0.085
}
```